The web search tool, a Claude API server tool that runs on Anthropic's infrastructure, comes in three versions:

- `web_search_20250305`, the earliest of the three
- `web_search_20260209`, which adds dynamic content filtering
- `web_search_20260318`, which adds response-inclusion control

These versions are capability-keyed, meaning the new and the old are both current. The deciding question is whether your application needs the capability that a later version added.